"Where does the customer's identity go this time?" asks a developer adding a streaming chat panel to an equipment-rental booking system. The existing batch job calls Claude through `InvokeModel` on Amazon Bedrock, and the new panel uses the streaming version of `Converse`.

The identity in question is `user_profile_id`. Under Enterprise Frontier Safeguards (EFS), a user profile identifies an end customer to Anthropic and is linked to that customer's Bedrock project. For the Messages API and for `InvokeModel`, `user_profile_id` sits in the request body. `Converse` is the exception: there it goes inside `additionalModelRequestFields`. Streaming changes nothing, as each streaming version takes the ID in the same place as its API.

The chat panel should therefore put the `uprof_` ID in `additionalModelRequestFields` and name the project with `projectIdentifier` in the body. An EFS request with a missing or different profile fails with a 400 error.